**Continuing a Claude response that stopped at a limit (PHP)**

When a response from the Claude API stops because it reached a limit, a PHP application can have it continued. Two things are needed: the beta value `resumption-2026-10-08` on the request, and the `resumption` option turned on. Controlling how long the server keeps working on a request is the job of a different setting, `server_timeout_minutes`. Both capabilities arrived in the Anthropic PHP SDK on 2026-12-22 with version 1.25.0.